**Q: We're quoting a brand-new part, no routing, no job history. I'm new to this plugin, so where would a low and high even come from?**

A: The quote-build skill in Claude for Manufacturing then works from the lower two rungs of its hours ladder. Rung 3 is hours derived from a geometry estimate, either by the CAM path (timing toolpaths in Fusion) or the feature path (calculating cut time per feature). Where both paths ran, they bound each other. If they did not both run, the range comes from the cutting data's own spread where the table gives one, and failing that it is a single point. Rung 4 is first principles, such as library feeds or the estimator's judgement. Its range is whatever the stated assumptions produce, and each assumption is named.